An in-house HTTP wrapper sits under every script at a solar-panel monitoring company, and it sends only the headers that someone lists in its config. A developer adding a call that reads the networks permitted to reach Claude needs to know what to list.

Managing the IP allowlist through the Claude Admin API is a beta feature. Besides a credential, every request to `/v1/organizations/ip_allowlist`, whether a `GET` or a `POST`, must include two headers: the `anthropic-version` header and this beta header:

```
anthropic-beta: admin-ip-allowlist-2026-10-22
```

Both belong in the wrapper's config for reads as well as writes. If the developer moves the script to Anthropic's SDK or the `ant` CLI, those tools send the beta header for the caller. In the Python SDK, the read is `client.beta.organization.ip_allowlist.retrieve()`.